Deel's plugin for Claude handles time-off with two tools shown in its Claude marketplace listing: `create_time_off_request` and `cancel_time_off_request`. As the names indicate, one creates a time-off request and the other cancels one. The plugin connects Claude to a user's Deel account, and the listing says that handling time-off is among the tasks users can carry out in natural language.